**Q: So I noticed Claude can use my location, which got me wondering. What does Anthropic say it does with that, and where is it in the Privacy Policy?**

When you choose to share your location with Claude, Anthropic uses it to help pull information relevant to your query. Restaurant recommendations for a particular city are one example. In the Privacy Policy, device location falls under "Technical Information", which Anthropic added to Section 10 (Legal Bases for Processing). The addition was among the changes announced for September 28, 2025, whose effective date was later moved to October 8, 2025.